Started by hand, a real-estate portal's listing agent works fine on Claude Platform on AWS. The attempt to make it run every morning by itself is rejected with a 400, and the developer is hunting for a setting to edit.

No such edit exists. On Claude Platform on AWS, each run of a Managed Agents scheduled deployment (beta) creates its session as an IAM role in the customer's AWS account, named in the agent's `execution_identity`. Creating a deployment for an agent that lacks this field returns a 400 error. The role can be set only when the agent is created, and not in the Claude Console.

The remedy is a second agent, created with `execution_identity` set to this value, using the ARN of the portal's own role:

```json
{"type": "aws_role", "role_arn": "arn:aws:iam::123456789012:role/example-role"}
```

The deployment then points at the new agent.